Before Claude on Google Cloud's Vertex AI does anything else with a question like "What is quantum computing?", it cuts the text into pieces. A simplified split gives "What", "is", "quantum", "computing", and "?". The pieces are not always full words, since word fragments, spaces, and symbols also qualify. Each piece is called a token, and the step that produces them is called tokenization.